A landscaping contractor keeps her books in one system, sells planters through an online store, and gives her crew company cards. She wants a single cash forecast that sees all three, and she worries it will take ages to assemble. Anthropic's small-business plugin, in the GitHub repository anthropics/knowledge-work-plugins, includes a cash-flow-snapshot skill whose reference file v2_sources.md, titled "More sources", covers this case. It adds data legs, meaning extra feeds of figures, from accounting ledgers, Shopify and Ramp into the same forecast model. The forecasting logic does not change; the added legs widen what the model can see. The file also tells Claude to pull everything in one parallel batch instead of querying each system in turn. Its stated reason: "A forecast that touches five systems serially is a forecast the owner stops waiting for."